**Q: If someone clicks my custom connector install link, it's installed in their Claude account in one click, right?**

No, the click alone adds nothing. A custom connector install link makes claude.ai open the **Add custom connector** dialog with your MCP server's name and URL prefilled, along with a notice that those values came from an external link. The user has to look them over and confirm before the connector is added. Anyone who is signed out is asked to sign in first and then sees the prefilled dialog.

Prefilling is all the link does. It can't skip the user's review, and your server gains no permissions beyond those the user confirms.